**I keep seeing `{"type": "ephemeral"}` in Claude prompt caching snippets. Is that a content block of its own that I append after my text?**

No, it is a value. In the Claude Messages API, `{"type": "ephemeral"}` is what you assign to a key named `cache_control`, and for block-level caching that key goes inside an existing content block, beside the block's `type` and `text`:

```json
{"type": "text", "text": "<large shared prompt...>", "cache_control": {"type": "ephemeral"}}
```

Two `type` keys appear there. The outer one says the block is text, and the inner one belongs to the cache marker.

To choose the block, find your stable prefix, meaning the opening part of the prompt that stays the same from one request to the next. The last block of that prefix gets `cache_control`.